A veterinary clinic manager is tired of pasting three old emails into every chat with the words "write like this". She does not remember being offered anything better when she installed the add-in.

Claude for Outlook can build a writing style guide from her sent mail. It asks during setup only if Claude can already reach the mailbox, which may be why she saw no offer.

She can start it later. Wherever the add-in has a per-user key, an identifier with which it marks the guide as hers, Settings has a "Learn my writing style" button under Writing style. The button first says what Claude will read, and the read runs after she confirms. The add-in then sends recent sent mail, with each message's first recipient address, to the model endpoint. Learning the style again later takes the same button and the same confirmation.